The `permission_policy` field decides what happens to a built-in tool's calls in Claude Managed Agents (beta). It is set on a tool's entry in the `configs` array of the `agent_toolset_20260401` toolset. Depending on the policy, that tool's calls run without confirmation, require confirmation, or go to the server, which evaluates each call. This is separate from `enabled`, the field on the same entry that turns the tool on or off.